`next_page` is the pagination cursor in responses from `GET /v1/organizations/cost_report`, the legacy Claude API cost endpoint. It is an opaque string that goes into the `page` query parameter of the following request. The boolean `has_more` indicates whether further results exist, and when it is false, `next_page` is `null`. A follow-up request carries the cursor like this:

```bash
curl -G https://api.anthropic.com/v1/organizations/cost_report \
    -H 'anthropic-version: 2026-10-21' \
    -H "Authorization: Bearer $ANTHROPIC_API_KEY" \
    -d 'starting_at=2025-08-01T00:00:00Z' \
    -d 'page=page_MjAyNS0wNS0xNFQwMDowMDowMFo='
```